**Planning for a pending async tool confirmation**

Async tool confirmations in Claude Managed Agents (beta), where the agent calls tools from scripts, come with three expectations for the period before you answer:

- **Order:** a call that you allow can start while an earlier call still waits.
- **State:** other calls can change files, the shell's working directory and its environment variables.
- **Alternatives:** the agent can reach the waiting call's goal in another way.